A student building a tutoring agent wants the smallest Terraform block that creates a container for the agent's memories. He also worries that a classmate in the same workspace has already taken the label he had in mind.

With the Anthropic Terraform provider, the resource is `anthropic_beta_memory_store`, and it has exactly one required argument: `name`, a String. The name must be 1 to 255 characters long and must not contain control characters. His second worry is unfounded, because memory store names don't have to be unique in a workspace, so his store and his classmate's can carry the same one.

```terraform
resource "anthropic_beta_memory_store" "example_beta_memory_store" {
  name = "team-runbooks"
}
```

Every other argument he could set on the resource is optional.